**Q: My Claude Code session uploads files to Google Cloud Storage, and I'm getting a 403 that begins "request refused by the agent proxy, not by Google:". Are my bucket permissions wrong?**

As the text says, the refusal came from the self-hosted Agent Proxy rather than from Google. One cause of a body that starts with `request refused by the agent proxy, not by Google:` is a call made with a Google Cloud service account key. The proxy sends that key's access token only on some Cloud Storage JSON API and BigQuery calls. Read the remainder of the response body, which gives the reason and what to do. Since you're uploading, note that resumable uploads are refused, so set your client to upload in one request.